An operations director at a bank saw how much effort her first team put into teaching Claude its routine, and she worries that every further team will cost the same. Anthropic's Claude adoption roadmap for financial firms says that over time skills, the encoded workflows teams build for Claude, begin compounding across teams.

The mechanism is reuse. A skill built for one team can be adapted for another when their work shares workflows or structure. Anthropic's example is a fraud review workflow and an AML (anti-money laundering) check workflow, which share most of their structure. For that reason, adding a second team usually goes faster than the first, and the firm's skill library grows. When she chooses the next team, she looks for one whose work resembles the first team's, and has it adapt the existing skill instead of starting from nothing.